**Selecting a Claude model in a Foundation Models app**

To use the API model `claude-opus-5-5` from Swift through Apple's Foundation Models framework, write `.opus5_5`:

```swift
ClaudeLanguageModel(name: .opus5_5, auth: auth)
```

Here `auth` holds the app's credential. The name tracks the API model ID, and it brings along the capabilities of the model, meaning what that model accepts in a request. When a new model arrives, its name appears in a release of the package. These names are compiled-in constants of `ClaudeModel`, the identifier type of `ClaudeForFoundationModels`, which is in beta and targets the OS 27 betas.